`/claude-api hillclimb`, given the goal "Cut cost per request", runs its own search for Claude API savings once the project has an eval. It is one of two routes open at that point. The other stays inside the `/claude-api cost-optimize` workflow and measures that workflow's ranked shortlist of cost levers against the eval, one change at a time, keeping or reverting each.